**I added a workspace to our telemetry destination with the Claude API, got a 200 back, and now that workspace's spans have stopped arriving. Isn't "add" supposed to turn export on?**

Not always. What the Claude API's Add a Telemetry Destination Workspace endpoint does to your spans depends on the kind of workspace list the destination has. With an `include` list, adding a workspace makes its spans start going to the destination. With an `exclude` list, adding a workspace makes its spans stop going there.

Your symptom matches an `exclude` list: the call succeeded, and the workspace joined the set that the destination leaves out. The request looks the same in both modes, `POST /v1/organizations/telemetry_destinations/{destination_id}/workspaces/{workspace_id}`, so confirm which mode the destination uses before you add anything to its list.